MYOB is a listing in the Claude plugin marketplace. Its stated purpose is to help users understand their MYOB business finances with Claude. According to the listing, a user can see how the business is performing directly from a conversation with Claude. The feature is currently in beta.